The container skill reference in beta Messages, made of `SkillID`, `Type` and `Version`, went by the name `BetaSkill` in the Anthropic Go SDK until release 1.68.0 on 2026-08-27. That release renamed it `BetaContainerSkill` and turned `BetaSkillType` into `BetaContainerSkillType`. Go code that refers to the reference type therefore needs the new names from 1.68.0. On the request side nothing was renamed: `BetaSkillParams` kept its name.